Fast mode trades money for throughput on Claude Platform. A request that opts in with `speed: "fast"` on a supported model, such as Claude Fable 5.2, Claude Mythos 5.2 or Claude Opus 5.5, can produce up to 2.5x more output tokens per second (OTPS) than it would at standard speed, and it is billed at premium pricing. The 2.5x figure is an upper bound, and it applies to OTPS only. Time to first token (TTFT), the wait before any output appears, is outside what fast mode improves.